**IP allowlisting and Claude Docs collaboration**

IP allowlisting on a Claude Enterprise plan covers two ways of working with Claude Docs, one of Claude's artifact types. When the feature is on, live editing and collaboration in Claude Docs are available only from allowlisted IP addresses, and so is access to Claude Docs from connected tools. The feature is for Enterprise plans only, and it doesn't limit artifacts shared outside the organization.